The archive operation on a thread in Claude Managed Agents (beta) accepts only an idle thread. A thread is the context-isolated event stream in which one agent of a multiagent session runs, with its own conversation history. If that agent is still running, the client first sends a `user.interrupt` event to stop it and archives afterward. Threads belonging to a dynamic workflow run, which the agent starts for work with many pieces, are excepted: none of them can be archived while the run remains open.